**`close()` and its counterparts on an unfinished thread stream**

`close()` ends a stream in the Java, Ruby and PHP SDKs for Claude. It is required when code abandons a streamed turn on a message thread helper (message threads are in beta) before the end, because ending the stream frees the thread for its next turn. The remaining SDKs do it their own way:

| SDK | How to end the stream |
| --- | --- |
| Python | Leave the `with` block |
| TypeScript | Leave the loop or call `abort()` |
| Go | Call `Close` |
| C# | Dispose of the enumerator (leaving `await foreach` does so) |